New teachers join a music-lesson marketplace daily, and the signup handler needs to set aside a place for each teacher's outside logins, labelled so that it can be matched to the teacher's account later.

In Claude Managed Agents (beta), that place is a vault, the collection of credentials for one end user. The Python SDK creates one like this:

```python
vault = client.beta.vaults.create(
    display_name="Alice",
    metadata={"external_user_id": "usr_abc123"},
)
print(vault.id)  # "vlt_01ABC..."
```

`display_name` names the vault. `metadata` is optional, and here it maps the vault back to the marketplace's own user record. The handler keeps `vault.id` for referencing the vault at session creation.

One warning applies: vaults and credentials are workspace-scoped, so any API key with access to the workspace can reference this vault when creating a session. Revoking access means deleting the vault or the credential.